Before a claim is submitted, its diagnosis codes can be checked for correctness and for billability through the ICD-10 MCP connector. The check takes a single code or several. The tool reference that accompanies the Prior Authorization Review Skill in Anthropic's anthropics/healthcare GitHub repository assigns this pre-submission claim validation to `icd10_validate`.